A genealogy service's agent kicks off a long scan of record images, replies to the user, and leaves the scan running until the user returns. On self-hosted Claude Managed Agents 0.15.0 on Kubernetes, a coffee break did no harm. The team is about to upgrade to 0.20.0 and wants the same behavior.

The setting to look at is `sandbox.idleTimeout`. Its old default was `30m`. In releases after 0.15.0, an idle sandbox ends after about 5 minutes, and its processes end with it, which would cut the scan short.

If your agents leave processes running, set `sandbox.idleTimeout` to `30m`. Put the value in every sandbox values file, such as `cma-values.yaml`, since any file left without it gets the shorter timeout.